**Customer use** is the setting that applies to a Claude Platform organization behind a product for people outside your company. The data retention exemption, available through the beta Enterprise Frontier Safeguards application, does not extend to such products. That holds whether or not the product is a promptable offering, meaning one where outside users prompt the model and get open-ended responses. After the product's organization receives this setting during Finish setup, you cannot reverse it yourself. Decide earlier how the product will reach Covered Models (those requiring data retention) under Legacy zero data retention.